# Comparison: Launch Questions and Marketing Questions in the product-legal Setup Interview

In Anthropic's claude-for-legal repository, the product-legal plugin's cold-start-interview skill has Claude collect answers from product counsel that other skills in the plugin later use. The framework questions in Part 2 and the marketing questions in Part 3 serve different skills.

| | Framework questions (Part 2) | Marketing and claims (Part 3) |
|---|---|---|
| Skill fed | `/launch-review` | `/marketing-claims-review` |
| Effect | The categories become the section headings of every launch memo | The substantiation standard and comparative-claims posture drive how marketing copy is flagged |
| Role question | Is review a formal sign-off or advisory? | Does product counsel review copy, or a separate marketing legal function? |

For launches, Claude asks whether counsel checks each one against set categories, with contractual, privacy, IP and regulatory given as examples. It also asks what form the review takes when finished: a memo, a ticket comment or a Slack thread.

For marketing, Claude asks about policy. A comparative claim is a statement such as "faster than X," and counsel says whether these are allowed, discouraged or banned. The substantiation standard is the level of support a claim requires, and the skill phrases the choice as whether claims need data before they ship or whether "we think so" is okay.

Part 2 also contains a set of prompts that ask mostly for examples. The skill calls "P0 vs. FYI" the key question of that part, separating issues that block a launch from those that only need noting. Claude puts it three ways:

- "What's an example of something you blocked a launch over?"
- "What's an example of something that looked scary but you said "ship it"?"
- "What's the thing PMs keep asking about that's almost never a problem?"

PMs here are product managers.